Dmitri's work laptop is out for repair, and he has a report due. His gaming PC at home is faster anyway, and he keeps it patched himself. He is an Approved User, one of the people approved under his company's Red Team Access grant in Anthropic's Cyber Verification Program.

He cannot use the home PC, however well it is maintained. The Managed Devices requirement for Red Team Access says that Approved Users must reach the Granted Workspace, the workspace covered by the grant, only from devices that the customer controls, and personal devices are excluded. Those customer-controlled devices must also receive automatic or regularly scheduled operating-system updates. A loaner laptop from the company's IT team works if the company controls it and it is on such an update schedule.